`SESSION_ID` and `ENVIRONMENT_ID` are placeholders in the paths of `policy.yaml`, the sandbox policy of the claude-quickstarts `openshell/` demo. The script `on-work.sh`, which runs for each claimed session, replaces both with the real IDs using `sed` before it calls `sandbox create`. An NVIDIA OpenShell sandbox created from the file as it sits on disk keeps the placeholders, so every call the worker makes gets a 403 with `"error":"policy_denied"`, starting with the heartbeat. A sandbox created by hand needs the same substitution.